Prompt caching reads fall into three price tiers on Claude Platform, each a percentage of the model's base input price:

- 2.5%: Claude Fable 5.2, Claude Mythos 5.2, Claude Fable 5.1, Claude Mythos 5.1
- 5%: Claude Opus 5.6, Claude Opus 5.5, Claude Sonnet 5.6, Claude Sonnet 5.5
- 10%: the general rate

Because the tier depends on the model, one figure cannot describe cache read pricing everywhere. On Claude Fable 5.1, 2.5% of the $10 input price gives $0.25 per million tokens.